Some spreadsheet jobs have several steps, such as explaining a model's tabs, adding visual elements, commenting formulas and then extending the projections. A user who wants Claude to develop sophisticated layouts and logic during a multi-step task of this kind can switch on Extended Thinking. Doing so is a choice and not a requirement for having Claude work on the spreadsheet.